**Q: My little MCP server has no sessions and no auth. Am I missing anything if I add tasks as is?**

You are missing a disclosure. Under SEP-1686, the Tasks proposal for the Model Context Protocol (created 2025-10-20), a receiver (the side that runs tasks) that does not bind tasks to a session or an authentication context SHOULD document this limitation clearly.

The reason is exposure: without that binding, task results may be accessible to any requestor that can guess the task ID. Put a clear statement in your server's documentation so that people connecting to it know tasks aren't isolated from one another's clients.

SEP-1686 is a historical record of the experimental tasks feature shipped in the `2025-11-25` specification, and it doesn't include later protocol changes.